**New to this: why does the Claude apps gateway setup on AWS include a database, and is it exposed to the internet?**

The gateway needs a place to keep session state, and that place is called its store. In the AWS example deployment of Claude apps gateway, the store is an Amazon RDS for PostgreSQL instance. It is not exposed: the instance is placed in private subnets, alongside the gateway container, and is configured as not publicly accessible. The gateway finds the database through a Postgres URL, which the example keeps in AWS Secrets Manager. As with the other resources in the walkthrough, this database setup is part of a working example that you adapt to your environment.